**Zoom Rooms calendar resource endpoints**

The calendar resource endpoints for Zoom Rooms are four operations with admin-only scopes, according to the granular OAuth scopes reference in the partner-built Zoom plugin of Anthropic's knowledge-work-plugins repository. The list operation uses the resource name `list_calendar_resources`, and the get, add and delete operations use `calendar_resource`.

```text
List calendar resources by calendar service    zoom_rooms:read:list_calendar_resources:admin
Get a calendar resource by ID                  zoom_rooms:read:calendar_resource:admin
Add a calendar resource to a calendar service  zoom_rooms:write:calendar_resource:admin
Delete a calendar resource                     zoom_rooms:delete:calendar_resource:admin
```